`Anthropic.MessageCreateParams` and `Anthropic.Message` are two of the type definitions in the Anthropic TypeScript SDK. The first types the parameters of a message request, and the second types the response.

```typescript
const client = new Anthropic();

const params: Anthropic.MessageCreateParams = {
  max_tokens: 1024,
  messages: [{ role: "user", content: "Hello, Claude" }],
  model: "claude-opus-5-6"
};
const message: Anthropic.Message = await client.messages.create(params);
```

The SDK has definitions for all request parameters and response fields. Docstrings describe each method, parameter and field, and most modern editors display them on hover.